**Q: Our Zoom Meeting SDK web app only joins meetings hosted in our own Zoom account. Am I right that we don't need one of these OBF or ZAK tokens to avoid the anonymous-join error?**

Yes. The error-code reference in the Zoom plugin, from Anthropic's knowledge-work-plugins repository, says that same-account meetings need no token. Error 4012, "Anonymous join not allowed", has two listed causes: joining a meeting outside your own account without authorization, and providing no OBF or ZAK token.

If your app later joins external meetings, the token depends on who is joining. A bot should use an App Privilege Token, which the reference labels OBF. For a user, get that person's ZAK token and supply it with the join.